Each review of a Claude-powered aquarium-care agent ends with the same remark: saltwater questions get freshwater advice. The developer has targeted feeding, lighting and filtration in separate rounds, saltwater cases lagged in all of them, and the saltwater guidance is already in the agent's files.

All three tells of a structural failure are present. In the `/claude-api hillclimb` workflow, which sorts a stalled eval's failures by root cause, structural means one of these: the content exists in the artifact (the material being tuned) but the model didn't reach it; the same review finding recurs across rounds; or one dimension, such as a language or a provider, underperforms regardless of which feature is targeted. Any one is enough to point to this bucket. The response is to reorganize, for instance by consolidating duplicated facts into one table, splitting a monolith file or fixing the routing, rather than adding more unreached content.